Fermentation notes at a craft brewery stopped updating, and a leftover folder sits under `/mnt/memory/` after each session. The culprit is a housekeeping script that deletes hidden files.

The brewery's agent runs on Claude Managed Agents (beta) in a self-hosted sandbox with a memory store attached. Every store directory holds a marker file, `.anthropic-memory-store`, which links that directory to its store. When the marker is missing or altered and the directory still contains files, the worker does two things differently. It does not sync the directory, and it does not remove it after finishing with the session.

The leftover causes further trouble, because the worker fails a work item if anything already exists at the store's path. The fix is to make the script, and any agent instructions about cleanup, leave `.anthropic-memory-store` in place and unmodified.